**When a single passing call falls short**

Picture a Claude Enterprise MCP tunnel deployed on three hosts. A member asks Claude to use a connector's tool, and the call succeeds, yet only one host logged it. Unless your procedure names a particular install to test, verification isn't finished. Make the call again, as many times as needed, until the other two hosts have a new line as well. The same rule covers several clusters. The log to read in each place belongs to `mcp-proxy`, the stack's proxy.